A real-estate search assistant collects bulky listing data from tool calls, and its developer wants the working history kept as small as possible. Her first idea is to have it summarized every 40,000 tokens.

Threshold compaction fits the goal. This Claude Messages API beta (header `compact-2026-01-12`) replaces older context with a summary once input tokens reach the number in `trigger.value`. Her number is too low, though: `value` must be at least 50,000 tokens. The earliest setting she can use looks like this in Python:

```python
context_management={
    "edits": [
        {
            "type": "compact_20260112",
            "trigger": {"type": "input_tokens", "value": 50000},
        }
    ]
},
```

If she leaves `trigger` out of the `compact_20260112` edit, the API waits for the default of 150,000 input tokens, three times the minimum.